Message Batches API processing time on the Claude API is described by two figures. The typical case is under 1 hour: most batches complete within that period. The upper bound is 24 hours, the maximum time a batch is processed. A batch here is a group of Messages API requests that is submitted at once and handled asynchronously.